**Q: I'm new to all this, so bear with me. I gather Claude can jot down notes in Nevis for me, but is adding notes the only thing it can do with them?**

No, the note tools go beyond adding. The Nevis MCP connector, which lets you work with the Nevis wealth management platform from Claude, lists five of them. The tool named for creating a note is nevis_create_note. For reading, there are nevis_get_note and nevis_list_notes, named for retrieving one note and for listing notes. The remaining two are nevis_update_note and nevis_delete_note, named for changing a note and removing it. Capturing notes without leaving the conversation is one of the uses that the Nevis listing in the Claude marketplace mentions.